**How to change a clinic's configuration in the legal-clinic plugin**

The legal-clinic plugin, part of Anthropic's claude-for-legal repository, keeps a law school clinic's settings, called the practice profile, in a plain text file:

```
~/.claude/plugins/config/claude-for-legal/legal-clinic/CLAUDE.md
```

**For a quick change,** open the file and edit it directly.

**For a full re-interview,** run the setup skill again:

```
/legal-clinic:cold-start-interview --redo
```

**To revisit one part only,** name that part:

```
/cold-start-interview --redo <section>
```

**To re-check what is connected,** run:

```
/legal-clinic:cold-start-interview --check-integrations
```

That check covers Clio and document storage. The plugin does not replace a clinic's existing case management; a clinic on Clio keeps it and the plugin works alongside it. The cold-start-interview skill describes a Clio MCP integration as an open question and points to `.mcp.json`.

**To change a position in conversation,** say "update my playbook to prefer X" or "change my escalation threshold to Y," and the relevant skill writes the change. The skill's closing note says that an output that feels off usually signals a position to tune, and that the output will say which one.

According to the skill, clinics most often adjust three settings later. Practice areas change when the clinic takes on a new one. Supervision style (formal review queue, configurable flags or lighter-touch) changes too, and many clinics start one way and shift after the first semester. Jurisdiction or local rules change when a matter lands in an unusual court. When the onboarding skill `/ramp` misses something, or `/draft` uses the wrong caption format, the fix is usually in this file.

The same note sets the expectation this way: "Ten minutes of setup gets you a working profile. A month of use gets you one that reads like you wrote it yourself."